**Keeping surprise fields out of a record**

An inventory script at a small bakery stores supplier notes in a table with exactly two columns. Amara, who wrote it in Python, wants Claude Opus 5 to return those two values and nothing extra. Her draft description of the record lists the fields and marks them as required, but it says nothing about unlisted ones.

Her draft is a JSON schema for structured outputs, the Claude API feature that takes a schema in `output_config` and makes a finished Claude Opus 5 reply follow it. One line is missing: `additionalProperties` must be false, written `False` in Python. The setting keeps Claude from adding other fields, and it isn't optional, because the API requires it.

```python
NOTE_SCHEMA = {
    "type": "object",
    "properties": {
        "supplier": {"type": "string"},
        "item": {"type": "string"},
    },
    "required": ["supplier", "item"],
    "additionalProperties": False,
}
```